Fewer visitors to a furniture shop's website are finishing their purchases, and the e-commerce manager wants an explanation he can grasp quickly and then dig into. He asks Claude, "What's driving the drop in conversion rate?"

Anthropic's Data Analyst plugin handles this through its `/analyze` skill, which classes such a question as a full analysis, meaning multi-dimensional exploration, trend analysis or comparison. For full analyses the skill tells Claude to present findings in four parts. Claude is to lead with the key finding or insight, support it with data tables and/or visualizations, note the methodology and any caveats, and suggest follow-up questions.

Under that format the manager reads the main conclusion first, then sees the tables or charts behind it. The methodology and caveats tell him how the result was reached, and the follow-up questions give him options for his next `/analyze` request.